**Tracking an agent sent to the background (Python Agent SDK)**

When Claude Code runs a new agent in the background, the `Agent` tool result identifies it by `agentId`, repeats its `description` and `prompt`, and sets `isAsync` to True. The path to the task output is in `outputFile`; check `canReadOutputFile` to learn whether direct reading is possible. On Claude Code v2.1.212 or later, `resolvedModel` reflects the model at the moment of backgrounding, and `modelsUsed`, set only after a model swap, gives the earlier sequence with back-to-back repeats merged. Python Agent SDK code recognizes this variant by `status: "async_launched"`.